**When my hook function has nothing to say, can it just fall off the end without returning?**

It shouldn't. The Claude Agent SDK counts a hook callback that returns nothing, such as a code path with no `return`, as a failed callback. If the matcher has `onFailure: "block"` (`on_failure="block"` in Python), that path blocks the action. The option needs TypeScript Agent SDK v0.3.317 or Python Agent SDK v0.2.177, or later.

Return `{}` to signal no opinion. For `PreToolUse`, which runs before a tool call, the normal permission flow then applies:

```python
async def check_policy(input_data, tool_use_id, context):
    file_path = input_data["tool_input"].get("file_path", "")
    if file_path.startswith("/etc"):
        return {
            "hookSpecificOutput": {
                "hookEventName": input_data["hook_event_name"],
                "permissionDecision": "deny",
                "permissionDecisionReason": "Writing to /etc is not allowed",
            }
        }
    return {}
```